A founder who wants to see where a product is sticking with customers, and where it needs to go deeper, can have Claude sort the existing customer base by how deeply each segment is integrated. The analysis records which workflows every segment has built on the product and which integrations it relies on. Anthropic's Founder's Playbook presents this mapping by integration depth as the first step in creating workflow lock-in, its term for making a product harder to leave.